A data engineer on a Mac noticed that his Code sessions in Claude Desktop had begun asking before shell commands that used to run without a word, and one of his routines sat waiting for approval.

Claude Desktop v5.11492.5 (2026-11-13) caused this. It changed sandboxed shell commands, meaning commands that run inside Claude Code's sandbox, on macOS and Linux. After that release, most of them asked first in the Manual and Accept edits permission modes, Auto mode checked many of them, and a routine could stop at a prompt.

To undo the change, he adds `"autoAllowBashIfSandboxed": true` to the `sandbox` block of `~/.claude/settings.json`, creating it if it doesn't exist yet:

```json
{
  "sandbox": {
    "autoAllowBashIfSandboxed": true
  }
}
```